**Cooperative cancellation in the MCP Tasks Extension**

Cooperative cancellation is the model that the Model Context Protocol (MCP) Tasks Extension (SEP-2663, created 2026-04-27) applies to tasks, the asynchronous handles that a server can return for `tools/call`. Under it, a client's `tasks/cancel` request only signals intent, and the server decides whether to honor it and when. The server's single obligation is to acknowledge the request; it is not required to stop the work. An eventual transition to the `cancelled` status is therefore not guaranteed.